A federation rule's `audience` takes the exact `aud` value found in a decoded Microsoft Entra token, and any difference makes the Workload Identity Federation exchange for an Anthropic access token fail. The value depends on token version. For v2.0 it is the client ID of the app registration that represents the Claude API audience:

```json
{
  "match": {
    "audience": "<APP_ID>",
    "claims": {
      "oid": "9f8e7d6c-1a2b-3c4d-5e6f-...",
      "tid": "<TENANT_ID>"
    }
  }
}
```

For v1.0 it is the identifier URI passed as `resource`, for example `api://<APP_ID>`.